**Questions and answers: failed requests to the Update Plugin endpoint**

Update Plugin (`POST /v1/organizations/plugins/{plugin_id}`) belongs to the Claude Plugins API, which only Claude Enterprise organizations can use. It sets and pins the version of a Plugin that members are served, and the pin cannot currently be undone.

**Where does the response say what went wrong?**
Look at `error.details.error_code`. Grouped by HTTP status, the endpoint's own codes are:

- 400: `cmek_key_disabled`, `cmek_key_network_blocked`, `scan_failed`
- 403: `sandbox_egress_restricted`
- 409: `scan_pending`, `skill_name_taken`

General HTTP errors can be returned as well.

**Why would a Plugin that a member built return 403?**
Ownership decides it. A member-owned Plugin cannot be updated through this endpoint, which handles organization-owned Plugins only.

**What does `skill_name_taken` mean when the Plugins API shows no skill with that name?**
The clash is with an organization skill that the Plugins API does not list. The check applies when the Plugin is in the organization's library marketplace and the requested version is not the one currently served. If that version would add a skill with the same name, the request gets a 409, and `details.skill_name` gives the name.

**Could a missing beta header be the cause?**
The header `anthropic-beta: ce-plugins-2026-09-01` is not required, though it is accepted. The rule to check is the fallback: any request that omits it has to include `anthropic-version`.